A default context window of 1M tokens, up to 128k output tokens, and always-on adaptive thinking describe both models that Anthropic released on June 9, 2026. They differ in who can use them. Project Glasswing participants got Claude Mythos 5, with model ID `claude-mythos-5`. The one open to every customer, and at launch the most capable such model, is Claude Fable 5, with model ID `claude-fable-5`.